The explore-data skill, part of the data plugin in anthropics/knowledge-work-plugins, lists four occasions for its use in its description. The first is encountering a new table or file. The second is checking null rates and column distributions. The third is spotting data quality issues like duplicates or suspicious values. The fourth is deciding which dimensions (categorical attributes for grouping) and which metrics (quantitative values for measurement) to analyze.